**I'm planning to save the streamed text fragments from Claude Managed Agents as my chat history. Any reason to wait for the final message?**

Yes, wait for it. The fragments you mean are event deltas, the live previews of response text in Claude Managed Agents (beta), and they are a best-effort display aid. The authoritative record is always the buffered `agent.message` event, which is emitted after the model request completes. Show the preview on screen if you like, but store the content of `agent.message`.

The reverse also holds: previews are never required for correctness. A client that ignores them entirely still receives a complete, correct session event stream, so a backend that only logs conversations can skip them.